For offline tests, an engineer at a climbing-gym membership company is building a fake server that imitates the calls behind a recurring newsletter agent. The draft routes assume `PATCH` for edits and `DELETE` for retiring a job, out of habit.

Those guesses don't match Claude Managed Agents (beta). All six operations on a scheduled deployment (an agent run on a cron schedule) use `POST`: CreateDeployment, UpdateDeployment, PauseDeployment, UnpauseDeployment, ArchiveDeployment and RunDeployment. The two operations on deployment runs, the records written per trigger attempt, use `GET`: ListDeploymentRuns and GetDeploymentRun.

```
POST /v1/deployments
POST /v1/deployments/{deployment_id}
POST /v1/deployments/{deployment_id}/pause
POST /v1/deployments/{deployment_id}/unpause
POST /v1/deployments/{deployment_id}/archive
POST /v1/deployments/{deployment_id}/run
GET  /v1/deployment_runs?deployment_id=...
GET  /v1/deployment_runs/{deployment_run_id}
```

Against the real API, these routes require the `anthropic-beta: managed-agents-2026-04-01` header.